**Q: I ask Claude Code to upload a file through my connector, and the file never reaches my storage. Where do I look?**

First find out whether your MCP server received a call. If it received none, check the server's address against your Connectors Directory listing, since the match must be exact, and check the tool's schema against the required file argument.

If the server received the upload's first call but storage received nothing, look at what the server sent back. That response is the upload request, and it names a target: the URL where the file goes. Check the URL's host against the file transfer requirements, check an `include` target against the rules for `include` targets, and compare the whole response with the upload request format.